A small studio makes a writing assistant for screenwriters and calls Claude through Amazon Bedrock. The founders like paying through AWS, but they also want to try new Claude features on the day they come out, and they have considered keeping a second, separate integration just for experiments.

Claude Platform on AWS addresses both wishes. It is an alternative to Claude on Amazon Bedrock that Anthropic operates. Billing goes through AWS Marketplace, and feature access is typically same-day, which is the usual case and not a guarantee for every release.

The studio does not have to work out the move alone. Teams that already use Bedrock, such as those calling `InvokeModel` or `Converse` on the `bedrock-runtime` endpoint, can follow the migration guide provided for existing Bedrock users.